Saved logins is a Claude feature that stores a website username and password so that Claude can sign in on your behalf when it uses its browser. Once a login is saved, Claude can use it for a task that needs an account on that site. The feature is in beta. It is rolling out gradually to people in the US on the Pro, Max, and Ultra plans.